Your order-lookup and shipping functions may already be defined in your application, and you may want Claude to use them from a script. You can describe those functions to Claude, supply a code execution tool, and run whatever code Claude passes to that tool locally, next to the functions. Be aware that this executes untrusted code with no sandbox around it, and that the tool calls can become a route for code injection. The approach is named client-side direct execution, a self-hosted implementation of programmatic tool calling.